Suppose a workspace with the ID `wrkspc_01AbCdEf23GhIj` was created on Claude Platform on AWS in `us-west-2`. It stays tied to that one region, because a workspace binds to a single AWS region; the service supports all commercial ones. For SDK clients to find both values automatically, put the region in `AWS_REGION` and the ID in `ANTHROPIC_AWS_WORKSPACE_ID`.

```bash
export AWS_REGION='us-west-2'
export ANTHROPIC_AWS_WORKSPACE_ID='wrkspc_01AbCdEf23GhIj'
```